The data-visualization skill of Anthropic's Data Analyst plugin pairs three kinds of data with three color schemes. Sequential data, meaning ordered values, takes a single-hue gradient running light to dark. Diverging data, which has a meaningful center, takes a two-hue gradient with a neutral midpoint. Categorical data takes distinct hues, and the skill sets a maximum of 6-8 before a chart gets confusing.